Effort on the Claude API can be changed during a conversation in two ways: at the top level of the request, or per message. Per-message effort is an append-only form, meaning that it adds to the conversation and leaves earlier content and settings as they were. A top-level change modifies a request setting, and changing a request setting can restart the prompt cache. When cached prefixes are keeping latency low, per-message effort is the form to use.